Halfway through porting a real-estate listing assistant to Google Cloud Vertex AI, an engineer realizes that nobody verified whether Claude can still open a link that a buyer pastes into the chat. The port was planned as a straight copy of working code.

That check belongs before the code is written. Anything that targets Amazon Bedrock, Vertex AI, Microsoft Foundry or Claude Platform on AWS should depend on a Claude feature only once its availability on that platform is confirmed.

Here the feature is web fetch, a server-side tool. It is GA on the first-party Claude API but not supported on Vertex AI. An unsupported feature leaves two options. The engineer can send those requests through the first-party Claude API surface, or take a different approach, such as having the app's own code retrieve the page.